Before an iOS, macOS, visionOS or watchOS 27 (beta) app can call Claude without shipping a key or running a proxy, someone holding the admin role in the Claude Console organization must be involved, with the Apple Developer Team ID at hand. The Xcode project changes too: open the app target's **Signing & Capabilities** settings and add the capability named **App Attest**. Together these are the requirements for configuring App Attest authentication in the beta Swift package Claude for Foundation Models.